**When a diff adds "be careful"**

Imagine that round 4 of improving a Claude-powered app against a fixed eval proposes a system prompt edit containing a useful new rule followed by "be careful." The second part has no operational content, so it is deleted before the files are edited. Platitudes and descriptions of what already happens by default get the same treatment. Such lines pile up one plausible sentence at a time, which is why the `/claude-api hillclimb` loop repeats this cleanup each round as its de-fluff pass.